Claude's built-in import flow brings memory over from another AI provider in three steps. First, run an export prompt in the current AI service so that it lists what it has stored about you. Second, open the import flow in Claude. Third, paste the exported text and submit it. The flow works on the web and Claude Desktop for Free, Pro, Max, Ultra, Team, and Enterprise plans, apart from Enterprise organizations on the legacy memory experience, and imports are experimental.